**Q: Can the final proof from /math-proof:solo just point to a lemma in the notes file? And what if the problem isn't fully cracked?**

Pointing to the notes isn't allowed. The solo skill in the math-proof plugin for Claude Code requires `DIR/proof.md`, the deliverable in the run directory DIR, to be self-contained, with every argument the solution relies on written out in full. Its reason is that proof.md is read on its own by a referee who cannot open any other file, the notes included. As for unfinished problems, Claude is told to write proof.md either when the problem is resolved or when it has taken the problem as far as it can. The skill states that "A partial answer is much more useful than none."